A `url` plugin marketplace may need more than one HTTP header, for example a bearer token plus `X-Tenant`. Claude Desktop on 3P attaches all of them to every request to that marketplace when the credential script writes them to stdout as one flat JSON object, such as `{"Authorization": "Bearer …", "X-Tenant": "acme"}`. Git marketplaces can't use this output form. Reusing an inference credential helper's output fails too, because its `{"token": …}` object isn't accepted for marketplaces. The script that prints the headers is the one named in the entry's `credentialHelper`.